Omar coordinates several Claude Code sessions during a large refactor. One of them passes along huge test logs and sometimes fires off many updates in a row. On an older version, the receiving session never saw some of them, and nothing warned the sender.

The tool involved is `SendMessage`, which carries messages between Claude Code sessions, and two releases changed how it fails. In 2.1.235 (August 18, 2026), it began refusing up front any message too large for cross-session delivery, instead of silently dropping it. In 2.1.236 (August 19, 2026), it began refusing further messages to a session once a rapid burst would exceed what that session's inbox accepts, instead of reporting them as sent while they were dropped.

On 2.1.236 or later Omar gets both refusals, so he can have the sender shorten the log or slow its updates.